Dimitri administers servers for a small media company. A developer has asked him to prepare a clean machine for building a video session bot, and he wants the exact package list so he only does it once.

The Zoom plugin's `video-sdk/linux` skill, in Anthropic's knowledge-work-plugins repository, lists the prerequisites for the Zoom Video SDK on Linux. They are installed with apt: the build tools first, then the system libraries. A log directory is created at the end.

```bash
sudo apt update
sudo apt install -y build-essential gcc cmake
sudo apt install -y libglib2.0-dev liblzma-dev libxcb-image0 libxcb-keysyms1 \
    libxcb-xfixes0 libxcb-xkb1 libxcb-shape0 libxcb-shm0 libxcb-randr0 \
    libxcb-xtest0 libgbm1 libxtst6 libgl1 libnss3 libasound2 libpulse0

mkdir -p ~/.zoom/logs
```

Qt5 is absent from the list on purpose. It is bundled with the SDK, and the skill says not to install the system version, so Dimitri leaves it off.